An application whose prompts must open with instructions, or must alternate captions and pictures, can still use Claude vision: `claude-opus-5-6` and the other supported models perform well with images after text or mixed into it. Results are best, however, when the pictures lead. The gain resembles the one that text prompts get from putting a long document first and the question last. When the layout is free to change, the structure to prefer is image-then-text.